Two free programs sit on a volunteer's laptop at a community radio station. One names a numbered edition of its license followed by four extra words, and the other names the same license with no number. She wants to know which terms she may follow when she shares copies.

Section 14 of the GNU General Public License version 3 (GPLv3) covers both cases. If a program specifies that a numbered version "or any later version" applies, she may follow either that numbered version or any later one published by the Free Software Foundation. If a program specifies no version number, she may choose any version the Free Software Foundation has ever published. The clause appears in THIRD_PARTY_NOTICES.md in Anthropic's anthropics/skills GitHub repository, which reprints GPLv3 because it lists FFmpeg 7.0.2 under that license.